**Q: Am I right that Claude for Manufacturing handles downtime cost per hour as carefully as the labor rate, even though it's only a calculated figure?**

Yes. The plugin marks labor rate, burden (overhead) rate and margin rules as sensitive, and it marks downtime cost per hour as sensitive too. The reason it gives is the calculation itself: downtime cost is derived from those three values, so it inherits their handling.

Of the five commercial values that the plugin maps to `MFG_*` environment variables, only scrap costing basis (`MFG_SCRAP_COSTING_BASIS`) is not marked sensitive. The plugin describes it as internal-only, but not confidential in the same way as the other four.